Two hundred developer laptops need the same code review plugin by Monday. Aisha, the IT administrator, has been emailing an install command and tracking replies in a spreadsheet, and she asks the owner of the company's Claude Code plugin marketplace to flag the plugin as automatic in the catalog.

The owner can't do that. No entry field in `marketplace.json`, the catalog file of a Claude Code marketplace, installs or enables a plugin without the user asking. From the catalog alone, users install plugins themselves with a command such as `/plugin install code-formatter@your-marketplace`.

The right tool belongs to Aisha. Setting `enabledPlugins` in Claude Code's managed settings is how an admin gets a plugin installed or enabled across a fleet without each person requesting it. She makes the change in managed settings, and the catalog entry needs no special flag.